**Inside and outside the harness hash**

The harness-integrity gate in the eval scaffold used by `/claude-api hillclimb` detects changes by hashing a defined set of files.

Included in the hash:
- the runner itself
- any lockfile beside the runner or in the directory it is run from
- the files named in `_state.json.harness_paths`

Not included:
- `node_modules/`
- interpreter or SDK versions
- any other file that `harness_paths` does not list